`send` and `list`, under `ant beta:sessions:events`, write to and read from a Claude Managed Agents session. The first accepts an inline event in `--event`, and the second can extract each event's text with `--transform`.

```sh
ant beta:sessions:events send --session-id "$SID" \
  --event '{type: user.message, content: [{type: text, text: "Summarize X"}]}'
ant beta:sessions:events list --session-id "$SID" --transform 'content.0.text' -r --format json
```

Live viewing in Anthropic's `ant` CLI is a separate matter: open the event stream first and send afterward.